**Capped retries with jitter for Claude API evals**

Retrying with jittered backoff means that an eval harness (the code around each model call) waits a randomized interval before resending a request that hit a transient Claude API error, a 429 or a 529, and gives up after a capped number of attempts. Left unretried, those errors appear as failures the model never made and can make one variant, or one time of day, look worse. Retrying with no delay does more damage than not retrying: it multiplies cost invisibly, and a single 429 can end in a torn-down batch.